**Opening text of the generated computer use system prompt**

Including the computer use tool in a Claude API request causes the API to generate a system prompt specific to computer use. It resembles the tool use system prompt but begins:

> You have access to a set of functions you can use to answer the user's question. This includes access to a sandboxed computing environment. You do NOT currently have the ability to inspect files or interact with external resources, except by invoking the below functions.

Whatever you pass in the `system` parameter is still respected and goes into the combined system prompt.